**Q: So the end-of-class writing for secondary social studies stays short, even in high school? I want to confirm before I plan my period around it.**

That's correct under Anthropic's `k12-lesson-plan-creation` skill. For grades 6–8, the exit ticket (the end-of-lesson answer to the supporting question) is a short, evidence-based constructed response of 1–2 paragraphs, and it may include a claim plus two pieces of evidence. For grades 9–12, students write a claim with cited evidence and reasoning that acknowledges complexity. The high school version has no fixed paragraph count; the skill sizes it to the minutes remaining in the period.